On the finance dashboard of a company whose Claude API agent writes unit tests for customer repositories, average spend per run has dropped since the response length limit was cut. An engineer asks whether the saving is real.

Spend per attempt is the wrong measure; the useful one is cost per solved task. Anthropic's coding runs tested a tight `max_tokens` cap, the ceiling on output tokens per response. The cap cut off a large share of attempts, and few of those were solved. Capped runs spent less per attempt but bought proportionally fewer solves, so cost per solved task did not improve.

That result is directional and guarantees nothing for this workload. The engineer can check it by dividing total spend by tasks solved and counting the responses that ended with `stop_reason: "max_tokens"` as failed attempts.